**Q: I'm the Owner of our company's Claude organization, and the scientists are asking for Open Targets. Where do I turn it on?**

On Claude Team and Enterprise plans, an Organization Owner adds the Open Targets connector from the admin area. The connector gives Claude access to the Open Targets Platform for identifying and prioritizing drug targets. Follow these four steps:

1. Open Admin settings > Connectors.
2. Click "Browse connectors".
3. Click "Open Targets".
4. Click "Add to your team".

This Owner path starts in Admin settings. The route for individual Claude users is different: they go to Settings > Connectors and click "Connect" on Open Targets.